`find_materials_for_lesson` is the Learning Commons Knowledge Graph tool that the `k12-lesson-differentiation` skill calls after locating a named Illustrative Mathematics lesson with `find_curriculum_lessons`. If that earlier search returns multiple candidates, Claude first echoes `fullOrdinalName` and `lessonName` back to the teacher for confirmation. Once the lesson is confirmed, the call is:

```
find_materials_for_lesson(lessonIdentifier, materialSource=["lesson", "activity"])
```

Claude extracts activity names and sequence, problem types and unknown positions addressed, and discourse moves. These ground tier task design in the actual lesson structure, and student-facing text is not to be reproduced verbatim.